Object code and its source code do not have to share one network server under the GPL. Two conditions apply when they are split: the second server, whether the conveyor's own or a third party's, supports equivalent copying facilities, and the conveyor maintains clear directions beside the object code pointing to the Corresponding Source. Using another host does not shift the duty, since the conveyor must still ensure availability for as long as these requirements need it. The rule is in section 6(d) of the GNU General Public License v3.0, whose text THIRD_PARTY_NOTICES.md in anthropics/skills reproduces for FFmpeg 7.0.2.